The PaperOffice plugin for Claude starts with the user connecting a company account. After that, Claude works with the business documents held there, and the marketplace listing names invoices, contracts, delivery notes, HR files, scans and phone photos. PaperOffice states that there are "No uploads into the chat": the documents stay in PaperOffice, a document management system, and Claude works on them in place.